A team moves a small classification prompt to another Claude model, and `cache_read_input_tokens` falls to zero although the text is unchanged. Another team makes a different move and sees cache reads appear for the first time. Both outcomes are possible with short prompts on the Claude API, which is why their caching should be tested again after every model change. The cause is the minimum cacheable prefix, a prompt caching threshold that differs from model to model.